**Where Zoom Video SDK wrapper calls belong in a Unity project**

A developer building a Unity app on the Zoom Video SDK has to decide which code calls the Zoom Video SDK Unity Wrapper. The Zoom Plugin, a partner-built Claude plugin for planning, building and debugging Zoom integrations, recommends gathering all of those calls behind a single layer. Its design guidance names that layer the Session Manager, the abstraction that stands between the Unity scene and the wrapper.